**Admin API and Organization API in Anthropic TypeScript SDK 0.130.0 and 0.131.0**

The Admin API gained several resources in version 0.130.0 (2026-09-30) of the Anthropic TypeScript SDK. The release added Claude Enterprise analytics, spend limits, and RBAC (role-based access control) groups and roles. It also added per-user usage and cost reports to Admin API analytics, Plugins and Plugin Marketplaces, and the ability to remove a plugin's org-wide installation setting. Organization API endpoints became generally available (GA) in the same version. Version 0.131.0, released on the same date, added a list spend limits endpoint.